**Q: When Claude's text editor tool writes a multi-line file, do I get an array of lines or something else?**

You get a single string. The `create` command of `str_replace_based_edit_tool` puts the whole content of the new file in `file_text`, and line breaks appear as `\n` in the JSON. The `path` field says where the file should be created. Here is an `input` that writes a small `unittest` module:

```json
{
  "command": "create",
  "path": "test_primes.py",
  "file_text": "import unittest\nimport primes\n\nclass TestPrimes(unittest.TestCase):\n    def test_is_prime(self):\n        self.assertTrue(primes.is_prime(3))\n        self.assertFalse(primes.is_prime(4))\n\nif __name__ == '__main__':\n    unittest.main()"
}
```

There are no separate lines to join. Your application writes the `file_text` value to `test_primes.py`, and each `\n` marks where one line of the module ends and the next begins.